**One menu after another is too slow**

A food-truck festival organizer collects menus from eighty vendors. The developer's loop sends one menu to an agent, waits for the list of pricing and spelling problems, then sends the next, opening a fresh conversation by hand each time.

The menus are independent, which suits fanning out in a Claude Managed Agents workflow (beta). A workflow is a program that an agent writes to run many agents and combine their results, and fanning out means that the program runs many agents at the same time. A typical case is three agents reading contracts simultaneously within one phase, a named stage of the run.

The manual setup goes away as well. Each agent works in its own session thread, and the server creates those threads as the workflow needs them. The developer describes the menu check, and the session's agent writes the program.